External Storage requests in the Admin API include sensitive actions, which a Claude Console organization should send with an `org:admin` access token because they change where data is stored or how it is protected. Creating, changing and activating External Storage use these paths:

```
POST /v1/organizations/external_storage
POST /v1/organizations/external_storage/{external_storage_id}
POST /v1/organizations/external_storage/{external_storage_id}/activate
```

`POST /v1/organizations/workspaces/{workspace_id}/archive` also counts as sensitive when the workspace being archived has External Storage attached.